"Eleven transactions are still uncategorized, totalling USD 6,800. Until those are coded, your estimate could be off by roughly USD 1,500 either way." This sample message names the open items and their effect on the tax number, and it comes before any calculation. An owner may choose to go ahead regardless, in which case the deliverable carries the issue as a stated assumption rather than a footnote. The message illustrates the gate before Step 2 in tax-prep, a skill in Anthropic's small-business plugin.